**Q: npm package, MCP Registry. How do I prove I own it?**

Add an `mcpName` property to your `package.json`. The MCP Registry, currently in preview, verifies ownership of an npm package by reading that property, and its value MUST match the server name, meaning the `name` field in the `server.json` that describes your Model Context Protocol (MCP) server.

For a server named `io.github.username/email-integration-mcp`, `package.json` would contain:

```json
{
  "name": "@username/email-integration-mcp",
  "version": "1.0.0",
  "mcpName": "io.github.username/email-integration-mcp"
}
```

Notice that `name` and `mcpName` differ in this file. The first is the npm package name, while the second repeats the server name from `server.json`.